While inspecting requests from a toy store's agent, an analyst finds that the opening call of every session has no cache mark on the conversation, though later calls do. She files it as a possible bug.

It is deliberate in Anthropic's commerce-agents reference agents. The rolling marker, the cache breakpoint on the newest persisted message, is skipped on a session's first call, when no assistant message exists yet. A one-shot session would pay for the cache write and never read it. If the session continues, the second call's marker covers those opening messages anyway.

The logic lives in `build_request_messages` and the loops' `rolling_breakpoint=` argument. If the analyst wants to debug with no rolling marker at all, the `rolling_conversation_cache` setting turns it off.